**Q: Quickest way to turn my repeated checks into something Claude Code runs?**

Write them as a skill, which is the most common way to encode repetitive steps into a verification loop (a cycle where Claude checks and attempts to fix its work). According to Delba de Oliveira's July 22, 2026 article "Building verification loops in Claude Code with skills," the fastest way to create a skill is to install the skill-creator plugin and let Claude interview you. The article's example prompt is:

```
/skill-creator Create a skill for verifying frontend changes end-to-end. Interview me about my workflow.
```